A jeweler is preparing two video ads. In one, a presenter simply talks to the camera. In the other, she lifts a bracelet whose clasp carries a tiny engraving. The jeweler assumes the highest resolution is the right choice for both opening images.

The QuickDesign skill, from the `quickdesign` plugin in anthropics/claude-plugins-community, draws the line differently for Nano Banana 2. It says to default to `2K` for talking-head, selfie and lifestyle edits, which covers the first ad. It reserves `4K` for cases where the video integrates a product with fine detail, such as engraving, label text or stitching, and pixel fidelity matters in the downstream render by the Seedance video model. The bracelet ad qualifies. Price differs too: the skill lists a 3× cost multiplier for `2K` and 4× for `4K`. The setting is passed through the `--resolution` flag, as in `--resolution 2K`.